# Questions about pauses, stops and departures of the Claude Meetings assistant

These answers refer to activities returned by the Compliance API at `GET /v1/compliance/activities`. The Claude Meetings assistant joins a meeting as a separate participant and writes notes to a Claude project.

**Does a `paused` record prove that the assistant paused?**
No. On `meeting_assistant_updated`, an `action` of `paused` or `resumed` captures what was asked for, and the request might not take effect.

**Why is the system shown as the actor on a pause?**
That happens when a person in the meeting asked the assistant itself to pause.

**What can `cause` say on `meeting_assistant_stopped`?**
It explains stops made by the service. `asked_to_leave` means someone in the call asked the assistant to go. `participants_not_verified` means it found a person from outside the organization, or it could not read the participant list. The service's other reasons fall under `service_ended`, and `unspecified` covers a reason with no published value yet. A stop by a member from the app has no `cause`.

**Is `leave_cause` the same field?**
It is a separate field on a separate activity. `leave_cause` belongs to `meeting_assistant_updated`, says why the assistant left, and is set only when `action` is `ended`. It shares `asked_to_leave` and `participants_not_verified` with `cause`, and it has further values such as `meeting_ended`, `meeting_idle` and `notice_not_posted`.

**Which field shows whether outsiders were on the invitation?**
Check `invite_audience` on `meeting_assistant_started`. It reports what the calendar invitation said about the invitees: `has_external`, `verified_internal`, `unknown`, `not_checked` or `unspecified`. It concerns the invitation, whereas `participants_not_verified` concerns who was found in the call or an unreadable participant list.